**Decision guide: answer, route or pause with is-this-a-problem**

The is-this-a-problem skill in the product-legal plugin (Anthropic's claude-for-legal repository) is built mainly for Slack, and it regards the triage replies sent there as internal legal advice. Not every question suits a same-minute answer, and the skill says where the others go.

**Does the question raise multiple issues or touch a novel area?** Such a question is actually complex and falls outside this skill. It is routed to launch-review or feature-risk-assessment, the plugin's workflows for launch review and feature risk assessment.

**Is someone asking "can you review this PRD"?** Reviewing a PRD (product requirements document) is launch-review work rather than triage.

**Does the request add an LLM to a workflow?** One of the skill's sample replies treats this as a ⚠️ verdict that calls for an AI governance triage. The use case is checked against the registry, and an AIA, the requirement that the skill says a new AI use case may trigger, is confirmed as done before shipping. The sample reads:

```
⚠️ Needs an AI governance triage — adding an LLM to this workflow means we need
to check the use case against the registry and confirm an AIA is done before it
ships. Takes a day. Want me to run `/ai-governance-legal:use-case-triage` now?
```

**Is the answer unclear?** The skill directs Claude to say "I'm not sure, let me look properly" instead of guessing. Its stated reasoning is that "a wrong fast answer is worse than a slow right one."

**Is it none of these?** A simple question with a confident answer is what the skill exists for, and Claude is told to give a quick call of ✅ Fine, ⚠️ Needs a look or 🛑 Hold.